**Must I resend system context on every turn?**

*Halfway through a Claude Managed Agents session my server fetches the user's timezone and passes it in a `system.message`. I've been repeating that event before each message in case it expires after one reply. Needed?*

Once is enough. The content of a `system.message` event applies to the turn it accompanies and to all subsequent turns, so the timezone remains in the session's system context going forward.

That persistence makes the event a fit for three kinds of mid-session additions: a different persona, revised constraints, and context fetched at runtime, like your timezone. Each event is appended to the system context and does not replace the agent's `system` prompt. The agent's primary model has to support `system.message`, or the event is rejected.